**Forgot the `passthrough` user profile ID on a thread turn**

*One code path dropped the `passthrough` user profile ID from a continue request, and the Claude API said `thread_not_found`. Do I just replay as usual?*

Fix the ID and retry instead. With message threads (beta header `message-threads-2026-08-12`), the `passthrough` user profile ID is compared with the create request that started the thread. Adding one, changing it or leaving it out returns a 404 with `thread_not_found`. The rule is one identical ID on every request of the thread, or no ID on any.

When the mismatch was accidental, resend the continue request with the correct ID. That is preferable to a replay, meaning a resend of the full conversation in a new create request, because a replay can lose earlier thinking blocks.